`partial_json` is the string field that holds one fragment of a web search call's input in a streamed Claude Messages API response. It belongs to an `input_json_delta` inside a `content_block_delta` event for the `server_tool_use` block, which is the block representing the search call. The first fragment can be an empty string.

```sse
event: content_block_delta
data: {"type":"content_block_delta","index":1,"delta":{"type":"input_json_delta","partial_json":""}}

event: content_block_delta
data: {"type":"content_block_delta","index":1,"delta":{"type":"input_json_delta","partial_json":"{\"query"}}
```

Joining all the fragments in order yields the full JSON, such as `{"query": "weather NYC today"}`. A `content_block_stop` event then closes the block.